Moving companies that use a damage-claim letter generator pay for their own Claude usage, but the vendor wants to cover the onboarding samples out of its own pocket while still counting them under each mover.

Linked billing, in beta on the Claude API, lets the operator choose the payer on every request. To pay itself, the vendor has two options:

1. Leave `billing_policy` out. The `user-profiles-billing-2026-10-01` beta header is then optional.
2. Send `billing_policy={"type": "billing_policy", "bill_to": "self"}`. The beta header is then required.

In both cases the request still carries the mover's user profile ID in the `anthropic-user-profile-id` header, which makes it count in that profile's usage whoever pays. The SDK sets the header from its user profile parameter.

One exception applies: if Anthropic has limited the vendor's organization to billing customers, the Claude API refuses both forms with `linked_billing_required`.